**Support incident postmortem (Claude Cowork use case)**

The support incident postmortem is a Claude Cowork workflow for operations teams. Claude reads the war-room record, meaning the channel where the incident's status updates and decisions were posted, and drafts the incident review that goes to customers. That draft quantifies the impact and assigns remediation owners. The team's job becomes editing and sending a finished first cut instead of writing the document from a blank page.